`managed_mcp_arrived` is the tag on a warning that version 0.3.326 added to the Claude Agent SDK for TypeScript. The warning is a `system/informational` message. It is sent when an administrator's `managed-mcp.json` file arrives while a session is running and the user's own Model Context Protocol (MCP) servers stop loading. An app that reads the session's messages can use the tag to tell the user why those servers no longer load.